**We removed the office range from our Claude IP allowlist by mistake, and nobody can open the settings page. Are we stuck?**

Not yet. The settings page is one way to repair a bad write, and the Claude Admin API's IP allowlist endpoints (beta, header `admin-ip-allowlist-2026-10-22`) are another. Any credential that can replace the list can also correct it, provided the request comes from an address that is still on the list. In a Claude Console organization that credential is an access token with the `org:admin` scope, and in Claude Enterprise it is an Enterprise Admin API key with `write:ip_allowlist`. From a listed machine, read the list, add the office range, and send the whole list back. If neither the settings page nor the API works, contact Anthropic support at https://support.claude.com.